Anthropic's Claude Code Analytics API is the Admin API component that reports, for each user and each day, how Claude Code was used in an organization on the Claude Platform. Its metrics cover sessions, code changes (lines of code, commits and pull requests), tool acceptance, and estimated cost by model. Requests authenticate with a Console Admin API key, which begins with `sk-ant-admin01-` and which an organization admin creates on the Admin keys page in the Claude Console. That key type cannot call the Claude Enterprise Analytics API, a separate API for Claude Enterprise organizations.